An IT technician at a school is moving a desktop automation script to the computer toolset in the Claude Messages API. Her earlier single-tool setup had options for the display number and for turning magnification on, and she wants to know where they go now.

Those options, `display_number` and `enable_zoom`, are not fields of a toolset entry. A `ComputerToolset20260801` entry carries only `type`, `configs` and `cache_control`. Every member of the computer tool family is enabled by default, zoom included, so she needs no setting to get zoom. Zoom is controlled via `configs.zoom.enabled`. If she decides to turn it off, the `configs` part of the entry reads:

```json
{
  "configs": {
    "zoom": {"enabled": false}
  }
}
```

A member disabled through `configs` is removed from the schema of the tool that the model is served.